# Tokens are the whole bill: the cost model of web fetch

Web fetch is the Claude Platform tool that retrieves the full content of a webpage or PDF so that Claude can read it. On the Claude API, the tool carries no fee of its own. What gets billed is the fetched content that becomes part of the conversation context, at standard token rates.

A response reports the number of fetches next to the token counts. This `usage` object describes a request that made one fetch:

```json
{
  "usage": {
    "input_tokens": 25039,
    "output_tokens": 931,
    "cache_read_input_tokens": 0,
    "cache_creation_input_tokens": 0,
    "server_tool_use": {
      "web_fetch_requests": 1
    }
  }
}
```

The `web_fetch_requests` value is a count of fetches. The token fields determine the cost.

Since tokens set the price, document size matters. Three typical sizes give the scale:

| Content | Size | Approximate tokens |
| --- | --- | --- |
| Average webpage | 10 kB | 2,500 |
| Large documentation page | 100 kB | 25,000 |
| Research paper PDF | 500 kB | 125,000 |

Each row comes to about 250 tokens per kB, so the research paper consumes as much as 50 average webpages.

The `max_content_tokens` parameter protects against Claude unintentionally fetching something large and consuming excessive tokens. Its value should follow from the use case and the budget. In the Messages API it goes on the `web_fetch` tool definition, and in Managed Agents it goes on the agent toolset's `web_fetch` entry.

The Message Batches API accepts the web fetch tool too. Web fetch calls made in a batch are priced the same as web fetch calls in regular Messages API requests.